**We have existing tables and workflows to move into Deepline, but all I really have is screenshots and some copied column settings. Will the migration skill accept that, and will it start running things right away?**

Screenshots and pasted column settings are both accepted. The clay-to-deepline skill in the Deepline plugin for Claude migrates a customer's tables and workflows to Deepline from any of four inputs: a CSV, a shared template, screenshots or pasted column settings. It does not jump straight to execution. The skill drafts Plays and identifies missing logic before running anything, so gaps in the migrated workflow are flagged at the drafting stage.